**Q: Our prompts and screenshots aren't changing, so can I reuse the token counts I measured on Claude Opus 4.6 after moving to Claude Fable 5.2?**

Measure again. Coming from Claude Opus 4.6 or earlier, the same text can take more tokens on Claude Fable 5.2. Recount your prompts, then revisit `max_tokens` and any compaction triggers you've set. The parameter is spelled `maxTokens` in the Java and PHP SDKs and `MaxTokens` in the C# and Go SDKs.

Your screenshots need attention as well. If you send images through the Messages API, budget for their higher resolution and token cost on `claude-fable-5-2`. Any code that rescales coordinates also has to be updated as part of this migration.